**Nothing appears after launching the Claude Science desktop app**

A launch of the retired Claude Science desktop app can end with nothing on screen, and the remedy depends on the platform. Mac users click **Claude Science** in the Dock, or open the app from the **Applications** folder. Linux users who see no browser tab take the URL printed in the terminal and paste it into a browser running on that same machine. To get a new address instead, they run:

```bash
claude-science url
```